A cloud engineer at a media company is documenting how her team's requests are addressed and authenticated on Google Cloud (Anthropic managed). She needs the form of the call that produces a sign-up link for a user profile, without AWS keys.

The Google Cloud example for Create Enrollment URL, part of the beta User Profiles API, uses a gcloud application-default access token as its Bearer credential and sends an empty body:

```bash
curl https://claude.googleapis.com/v1/projects/$ANTHROPIC_GOOGLE_CLOUD_PROJECT/locations/global/claudeOrganization/invoke/v1/user_profiles/$USER_PROFILE_ID/enrollment_url \
    -X POST \
    -H 'Content-Length: 0' \
    -H 'anthropic-version: 2026-10-21' \
    -H "Authorization: Bearer $(gcloud auth application-default print-access-token)"
```

The path carries the project in `$ANTHROPIC_GOOGLE_CLOUD_PROJECT` and the `uprof_...` ID in `$USER_PROFILE_ID`. The endpoint's stated purpose is a link that sends the profile's end customer to the Verification Portal from Claude Platform on AWS, and on the Claude API an action URL is created instead.